Preparation comes first for a platform on Claude Platform whose customers will apply to Anthropic for Enterprise Frontier Safeguards (EFS). If what the platform offers is non-promptable, it holds off on sending links until it has checked which customers it can serve with EFS. Every such platform also has an agreement to accept during organization setup, including one that already agreed to the zero data retention (ZDR) terms. That agreement is the EFS terms.